**We applied for Enterprise Frontier Safeguards through our vendor's link. Once we're approved, our own customers' usage through that vendor is covered too, right?**

It isn't. Approval that comes through a vendor's link covers your company's internal use of Claude through that vendor and nothing beyond it. The application in the Verification Portal, Anthropic's site for applying to programs, has you confirm exactly that.

A similar limit applies to Enterprise Frontier Safeguards (EFS, in beta) in general. EFS is restricted to your organization's internal use unless Anthropic approves your company to offer EFS to your customers. Extending it to customers therefore depends on Anthropic granting that specific approval.